# Worked example: a nightly report of newly listed plugins

An administrator of a Claude Enterprise organization wants a nightly report of organization-owned plugins that were not there the night before. The Plugins API supports this (it is closed to Claude Console organizations and to those with HIPAA readiness enabled), using an Enterprise Admin API key with `read:plugins`.

`GET /v1/organizations/plugins` returns results ordered by `created_at` descending, which suggests a shortcut: filter with `created_at[gt]` set to last night's run time. That approach can miss plugins, because one might enter the list carrying a `created_at` earlier than the previous listing. The dependable method fetches the full list and compares `id` values with the earlier list.

In Python, with `previous_ids` holding the set of IDs saved last night:

```python
client = anthropic.Anthropic()

plugins = client.organization.plugins.list(owner_type="organization", limit=20)

current = {}
for plugin in plugins:
    current[plugin.id] = plugin.name

for plugin_id in current.keys() - previous_ids:
    print(f"new: {plugin_id}: {current[plugin_id]}")
```

The loop is not capped at 20 plugins, because iteration fetches more pages automatically. The endpoint also covers members' personal marketplaces; `owner_type="organization"` is what limits this report to organization-owned plugins.

Suppose tonight's report shows `plugin_01Hq3vX8kZcN2mB7pR4tY9wL: sales-toolkit`, which a pipeline created with `POST /v1/organizations/plugins`. The name came from the uploaded files, as did its `display_name`, `description`, and `manifest_version`. If content scanning is on, the pipeline's create response showed `content_scan.status` as `processing`, with the verdict following asynchronously. The administrator can read the plugin's `content_scan` in the list response to see its current state.